Tool search and programmatic tool calling are two patterns for Model Context Protocol (MCP) clients, the agents that connect to MCP servers. Tool search loads tool definitions on demand by letting the agent search the catalog at runtime. Programmatic tool calling processes tool results in a code-execution sandbox. According to Anthropic, the two compose naturally across multiple MCP servers, and together they give leaner context, fewer round-trips and faster responses.